**Nothing to revoke, but room is still needed**

An Owner or Primary Owner compares the in-use list with a Claude Enterprise MCP tunnel's **Certificates** and finds every non-revoked certificate authority (CA) on it. All of them stay. A tunnel with just one install goes to the Anthropic account team at this point, and so does one where no cluster or host has a CA of its own, unshared with other installs. Where such a cluster or host does exist, the remedy is to remove that cluster or host. Release 3.0.0 is the earliest that qualifies for research preview tunnels.